**Q: New to Claude Code here. When it hands work to an agent, do I have to sit and wait until that agent is done?**

You don't. Background agent support arrived in Claude Code 2.0.60 on December 6, 2025, and it let agents run in the background while you kept working.

Four days later, Claude Code 2.0.64 (December 10, 2025) went further. It allowed both agents and bash commands to run asynchronously, and it let them send messages that wake up the main agent. To see whether your installation is at least as new as those two releases, check the version:

```bash
claude --version
```